Lena, a QA lead, is designing automation for a Claude Code plugin and needs the exact names of the moments it can attach to, so that her design document uses the right labels.

Those moments are hook events, and the hook-development skill in Anthropic's plugin-dev toolkit covers all nine of them:

- `PreToolUse`
- `PostToolUse`
- `Stop`
- `SubagentStop`
- `SessionStart`
- `SessionEnd`
- `UserPromptSubmit`
- `PreCompact`
- `Notification`

A hook is event-driven automation in a plugin, and the skill treats both prompt-based hooks (recommended, with LLM decision-making) and command hooks (deterministic validation). Lena can name each planned hook by its event in her document. When she is ready to build, a request such as "add a PreToolUse hook" is one of the skill's listed trigger phrases, as is "create a hook".